**Tool calls (30d)**

Tool calls (30d) is a topline metric (beta) in the developer portal giving the number of `tools/call` requests that Anthropic received for a Claude directory server in the last 30 days. It is a count of requests and not of users, so retries are included, and so are requests turned away for authentication problems. Protocol messages such as `initialize` and `tools/list` are not part of it.